**Briefing: Decagon's Choice of Claude and Its Reported Results**

**Subject.** Decagon, a customer support software platform whose AI agents run on Claude, is the subject of an Anthropic case study. This briefing summarizes why Decagon chose Claude and what the case study reports afterward.

**Selection.** Decagon evaluated various AI models before deciding. Two things settled the choice in Claude's favor: its ability to digest complex instructions and act on them, and its enterprise-grade security.

**Headline figures.** The case study leads with two numbers:

- 70% reduction in over-inferencing rates
- 98% positive developer feedback on AI comments

The first figure appears again in the case study's list of outcomes, which states that Decagon reduced over-inferencing rates by 70% with Claude.

**Outcomes reported without a number.**

- Customer satisfaction is higher. The case study attributes this to Claude's ability to follow complex instructions and policies exactly.
- Decagon's own customer support volume decreased, which freed time and resources for growing its business.
- In most cases, end-users resolve their issues without a human stepping in.

**How issues get resolved.** Decagon CTO Ashwin Sreenivas explained that the agents carry out tasks for customers and do more than answer questions. His example was a refund. The agent confirms that the customer is eligible, puts the refund through the payment system, and performs every step that a human agent would have performed.